Setting up a new affiliate network, campaign, custom column, flow, integration or lander is the purpose suggested by a group of create tools in the Claude marketplace. These tools belong to the plugin for Voluum, a performance-marketing tracking and analytics platform. On the plugin's listing they appear, in that order, as `create_affiliate_network`, `create_campaign`, `create_custom_column`, `create_flow`, `create_integration` and `create_lander`.